A developer running a recipe assistant on the Claude API finds that answers arrive slowly. She has a list of eight ideas for speeding it up and wants to rank them all. She has never built a test set for the assistant, though, and nobody has discussed paying for test runs.

Ranking many ideas is the job of a measured latency search, which weighs many changes against each other on an eval (a set of tasks that scores the workload). It assumes three things: the project has an eval covering this workload, many changes are to be compared, and a budget for measuring is approved or about to be.

The recipe developer has only the second. Without all three, the fitting approach is to try one change at a time. The search becomes an option once the eval and the budget are in place.